**Checking a model ID before billing it to a customer**

A planetarium show-script tool was pinned long ago to `claude-opus-4-5-20251101`. Science centers now want to pay from their own Claude organizations, and the maintainer wonders whether an upgrade must come first.

No upgrade is needed. Linked billing, in beta on the Claude API, bills requests to a customer's organization and supports that ID. The supported models are:

- **Haiku:** `claude-haiku-5-5`, `claude-haiku-4-5-20251001`
- **Sonnet:** `claude-sonnet-5-6`, `claude-sonnet-5-5`, `claude-sonnet-5`, `claude-sonnet-4-6`
- **Opus:** `claude-opus-5-6`, `claude-opus-5-5`, `claude-opus-5`, `claude-opus-4-8`, `claude-opus-4-7`, `claude-opus-4-6`, `claude-opus-4-5-20251101`
- **Fable:** `claude-fable-5-2`, `claude-fable-5-1`, `claude-fable-5`
- **Mythos:** `claude-mythos-5-2`, `claude-mythos-5-1`, `claude-mythos-5`, `claude-mythos-preview`

If the tool later moves to another model, the maintainer should confirm that its exact ID appears here. Requests that send `billing_policy` also need the beta header `user-profiles-billing-2026-10-01`.